**Troubleshooting: Claude's Slack settings disappeared after the first `terraform apply`**

*Applies to:* Claude Tag resources in Anthropic's Terraform provider, built on the beta Claude Tag API for Claude Enterprise organizations.

*Symptom:* You added an `anthropic_beta_claude_tag_slack_channel` resource for a Slack channel that people were already using with Claude. After the apply, stored settings are gone, or Claude has switched on or off without anyone asking for it.

*Cause:* A Claude Tag resource states the whole set of settings for its channel or workspace. Terraform clears whatever `settings` doesn't mention, with a channel's reply mode as the only exception, and an inherited value such as the workspace's then takes over. For a channel that was set up earlier, this happens on the very first apply. A workspace resource behaves the same way on its first apply.

*Recovery:* The cleared values can't be restored.

*Prevention:* Query the Claude Tag API for the channel first. If the lookup finds nothing, adding a resource is the correct step. If it finds the channel, either list every setting that should survive or import the channel. An import uses an `import` block in place of the resource block, and it names the channel by its `slch_` ID, which differs from the ID that Slack assigns:

```hcl
import {
  to = anthropic_beta_claude_tag_slack_channel.incidents
  id = "slch_011CZkZmRt4vNq8sHbYw2KdX"
}
```

Run `terraform plan -generate-config-out=channel.tf`, and Terraform writes a resource block containing the stored settings to `channel.tf`. Check those settings, run `terraform apply`, and delete the `import` block if you like.